Changing the scope of a Model Context Protocol (MCP) working group by vote takes a two-thirds majority, a higher bar than the simple majority that carries routine matters. For either kind of question, half of the active WG Members (working group members) are needed to reach quorum. A Core Maintainer's comments count as advice, except where they are explicitly stated to be binding, and the rationale is always recorded along with the vote. These rules govern the formal vote, the decision step between lazy consensus and escalation.